The Realize Plugin, a Claude marketplace plugin for working with Realize campaigns in natural language, ships with the Realize MCP, which connects to mcp.realize.com. Its listing on claude.com names seven further parts: accounts, campaigns, diagnose-tracking, discovery, manage-campaigns, optimize-campaign and realize-analyst. Between them they find accounts, inspect campaigns, check pixel tracking, look up metadata, write changes, diagnose performance and route questions to the right tools.